`ended_at` on a Claude API Message Batch object (beta type `BetaMessageBatch`) holds the RFC 3339 datetime at which processing of the batch ended. The field is specified only once processing ends and is null until then. Processing counts as ended when every request in the batch has reached one of four outcomes: succeeded, errored, canceled, or expired.